An operator who pauses an agent on an older release of self-hosted Claude Managed Agents on Kubernetes shouldn't assume that session files in `/workspace` are safe for the length of the pause. For any release other than the latest, it is necessary to check whether deletion can happen while the agent is paused. The setting to look into is `dispatcher.retentionDays`.